**How long until a report shows a relabeled project?**

Some hours can pass between relabeling a claude.ai project and seeing the result in Claude Enterprise usage and cost reports. A report opened right after moving a project from `CC-4410` to `CC-2075` may therefore not show the move yet. The delay applies to changes to project tags, the tag key and value pairs that can be set through the beta Admin API.